**Questions and answers: three ways Claude for Outlook adapts to how you write**

*What are the three ways?* Claude for Outlook, one of the Claude for M365 add-ins, can build a style guide from sent mail, learn draft preferences from your edits to drafts, and propose changes to the Writing style field in Settings. Each has its own control.

*Who starts the read of sent mail?* You do, by agreeing immediately beforehand. Each agreement covers a single read and is not kept for later. A timer, a new chat, a change of user, loading the add-in, or a previous attempt that failed cannot start it. The add-in builds the guide by sending recent sent mail to the deployment's model endpoint, including the address of each message's first recipient.

*Who controls learning from edits?* Anthropic. The feature stays off unless Anthropic turns it on. When on, your edits to drafts are saved on the device and sent to the model endpoint to produce draft preferences, and a summary of those preferences is added to the Instructions field.

*How do proposals work?* After you say in chat how drafts should sound, Claude can suggest replacing one line of the Writing style field, or a single sentence if the line is long. You see the old and new text on a card, and the change is saved only if you allow it.

*Does accepting a proposal read my mail?* No. Neither proposing nor saving a change starts a read of sent mail.

*Can proposals be stopped?* Yes. Turn off "Let Claude suggest improvements" under Instructions in Settings.